# Case study: a monthly cost sheet that lists only current staff

The finance team of a Claude Enterprise organization wanted September's cost per employee, split by product. Grouping by `actor` (the identity behind a request) or `actor_type` together with other dimensions, for usage and cost alike, is one reason to move from the legacy Claude Enterprise reports to the beta Usage and Cost Analytics API, so the developer built on its cost endpoint in Python.

```python
import anthropic

client = anthropic.Anthropic()

rows = client.beta.organization.analytics.cost.list(
    starting_at="2026-09-01T00:00:00Z",
    ending_at="2026-10-01T00:00:00Z",
    actor_types=["user_actor"],
    group_by=["actor", "product"],
    limit=100,
)

for row in rows:
    actor = row.group.actor
    if actor is not None and actor.type == "user_actor":
        print(actor.user_id, row.group.product, row.cost.amount)
```

Two choices in this code deserve a note. The `actor_types` filter plus the `actor` grouping is what reproduces `user_usage_report` and `user_cost_report`. Without the filter, the sheet would have gained non-user identities and an `actor: null` row of unattributed usage. The field paths also differ from the legacy `user_cost_report.list(...)` results, where `row.actor.user_id` and `row.amount` sat at the top level. Dimensions now live under `group`, metrics under `usage` or `cost`, and every row states its own `starting_at` and `ending_at`.

Finance then asked to hide deleted users. The `exclude_deleted_users` parameter does this, and the request already met its condition: it must be combined with `group_by[]=actor`, or the API returns a 400 error. The parameter drops rows only where the actor is a user with `deleted: true`. It doesn't replace the `actor_types` filter, because rows for other identities and `actor: null` rows are outside its reach.